Letting Claude judge for itself whether a prompt needs thinking, and how much, is called adaptive thinking. A Claude API `messages/create` request asks for it with this setting:

```json
{"thinking": {"type": "adaptive"}}
```

A team that moves such a call to Claude's OpenAI SDK compatibility endpoint can't bring that type along. The request fails there with status 400, and the cause is the value `"adaptive"`. Before porting the call, the team should check which thinking values the compatibility endpoint accepts.